On a machine your organization manages, a Claude Code plugin eval may fail with a message starting like this:

```text
A shell tool (Bash or PowerShell) was granted but this machine cannot confine it (no sandbox backend on this platform, or it is not installed)
```

One possible cause is a `sandbox` key in the machine's managed settings. In that situation, either run `claude plugin eval` (v2.1.269 or later) without the shell grant or check with the administrator about changing the setting for your machine.